# Choosing a hook handler type in Claude Code

A Claude Code hook configuration names an event, a matcher that filters it, and an inner `hooks` array. Each object in that array is a hook handler, which runs when the matcher matches. Five types exist, selected by the `type` field.

| If the check or action is... | Use | How it works |
| :- | :- | :- |
| A script or shell command | `"command"` | The event's JSON input arrives on stdin, and results go back through exit codes and stdout |
| A service reachable at a URL | `"http"` | The JSON input is sent as an HTTP POST request, and the response body carries the result |
| A tool on an MCP server that you have configured | `"mcp_tool"` | Claude Code calls that tool |
| A judgment that fits in one model turn | `"prompt"` | A Claude model evaluates the prompt in a single turn and returns its decision as JSON |
| A judgment that needs to look at files first | `"agent"` | A subagent verifies conditions with tools like Read, Grep and Glob, then returns a decision |

Command and HTTP hooks share a JSON output format, so an endpoint answers in the same shape that a script would.

Between the last two types, the deciding question is whether evidence has to be gathered. A prompt hook is a single-turn evaluation, while an agent hook can search and read before it decides. Agent hooks are experimental and may change, which counts against building something on them that must stay stable.

Quantity matters for these two types as well. All hooks that match an event run in parallel, but when more than 12 of them are prompt or agent hooks, only 12 of those run at once. The remainder start as running ones finish, and a waiting hook's `timeout` begins counting only when that hook starts.